**Engineers can't grant themselves access to their saved logins**

An IT administrator at a game studio hears that sandboxed commands in Claude Desktop's Code sessions can't read saved SSH and cloud logins. Engineers tried listing the folders under `sandbox.filesystem.allowRead` in their own settings, but the studio's policy blocks that.

Claude Desktop v19.28495.1 (2026-12-15) gave administrators a way through: set `sandbox.credentials.preset` to `"none"` in Claude Code's managed settings. Only if this is the first managed setting, she also adds the following entry to keep Desktop's policy:

```json
"parentSettingsBehavior": "merge"
```

Some of the studio's Windows users work in WSL sessions. On Windows, where people use WSL sessions, `disableWslSessions` must also be set to `false` in machine policy.